**A pairing session: making MCP tools strict on Claude Sonnet 5.6**

Two engineers are connecting tool schemas from several MCP servers to the Claude API.

**Ana:** The request started returning a 400 after I added `strict: true` to the imported tools. What does that flag belong to?

**Raj:** It enables strict tool use, one of the two structured outputs features. It holds a tool's inputs to the tool's schema. The other feature, JSON outputs, is set through `output_config.format` and controls the format of the reply.

**Ana:** Could we have too many tools? There are 90.

**Raj:** That count is fine. Claude Sonnet 5.6 and Claude Opus 5.6 take up to 256 strict tools in a request. Show me one of the properties.

```json
"assignee": {"type": "string", "nullable": true, "x-order": 3}
```

**Raj:** Both extra keywords are a problem. On Claude Sonnet 5.6 and Claude Opus 5.6, a keyword outside JSON Schema returns a 400. `nullable` comes from OpenAPI and `x-order` is custom.

**Ana:** I didn't write either one. Doesn't the SDK clean them up?

**Raj:** The SDKs leave such keywords in strict tools and in raw schemas. An MCP server's schema is one way they get in. Pydantic's `json_schema_extra` and Zod's `.meta()` are two more.

**Ana:** The field still has to allow null.

**Raj:** Put null in the type list. If a field has `enum`, `const` or `allOf`, use `anyOf` with `{"type": "null"}`:

```json
"assignee": {"type": ["string", "null"]},
"priority": {"anyOf": [{"type": "string", "enum": ["low", "high"]}, {"type": "null"}]}
```